A developer at a logistics company has a Java dashboard that hands route-planning jobs to an agent on Claude Managed Agents. Dispatchers stare at a spinner because the backend has no live view of what the agent is doing.

Claude Managed Agents delivers a session's events as a stream over server-sent events (SSE). A session is a run of an agent that already exists, and its events include the agent's messages, its tool calls and status changes. In the Anthropic Java SDK, where Managed Agents sits under `client.beta()`, the method is `streamStreaming`, which takes the session ID. Open it in a try-with-resources block:

```java
try (var stream = client.beta().sessions().events().streamStreaming(session.id())) {
    for (var event : stream) { // direct iteration needs Java SDK 3.3.0+
        if (event.isAgentToolUse()) {
            System.out.println("[Using tool: " + event.asAgentToolUse().name() + "]");
        } else if (event.isSessionStatusTerminated()) {
            break;
        }
    }
}
```

The dashboard can forward each event to the dispatcher's screen as it arrives.